Fullscreen rendering, a research preview mode of the Claude Code CLI that draws the interface on the terminal's alternate screen buffer, updates the display incrementally: it sends only the cells that changed from one frame to the next. These updates are positioned writes, and some terminals coalesce them incorrectly. Windows Terminal and other ConPTY-backed hosts are the most common cases. On an affected terminal, fragments of earlier output stay visible until the window is resized.